During outages, a video-streaming startup spins up a Slack channel where engineers work with Claude Tag. A postmortem generator requests the session transcripts a week later, but by then a bot has deleted the channel and nothing comes back.

Claude Tag session transcripts are cloud session transcripts with no default retention period, and three actions delete them:

1. Removing a channel.
2. Deleting the channel in Slack.
3. Disconnecting a Slack workspace.

After any of these, the Compliance API cannot return the transcripts. The bot's cleanup is the second case. An organization that has to retain Claude Tag transcripts exports them to its own archive as it ingests them, rather than waiting until they are needed. For this startup, that means storing each incident's transcripts while the channel still exists and pointing the postmortem generator at the stored copies.